**Fin said it passed my question along, but nobody has joined the chat. Is it broken?**

Probably not. Anthropic's support for Claude and Claude Console is asynchronous, so a person doesn't jump into the chat in real time. For users with human support access, such as Pro and Max subscribers, Team and Enterprise owners, and Console Admins, Fin (the AI support bot) forwards an inquiry to the Product Support team when it needs further investigation. A specialist then looks into it and posts a reply in the very conversation you started.

How long that takes depends on two things: your plan and how severe the issue is. You don't have to watch the window, because the reply is also sent to the email address on your Claude account.